The sampling parameters `temperature`, `top_p` and `top_k` are gone from version 1.x of the `anthropic` Python SDK. In code written for 0.x they show up in two shapes, as keyword arguments such as `top_p=` and as quoted dict keys such as `"top_p"`, so a search should cover both. A match counts only if it feeds an Anthropic SDK call; other uses of these words are unaffected by the upgrade.